**I assume the first reply to a security report from `/ticket-triage` always tells the customer to take some protective step. Correct?**

No, that line is conditional. The security initial-response template in the ticket-triage skill of Anthropic's customer-support plugin recommends an interim protective action only if action is needed:

```
Thank you for flagging this — we take security concerns
seriously and are reviewing this immediately.

I've escalated this to our security team for investigation.
We'll follow up with you within [timeframe] with our findings.

[If action is needed: "In the meantime, we recommend
[protective action]."]
```

The unconditional parts thank the customer for flagging the concern, say that it is being reviewed immediately, report the escalation to the security team, and promise findings within a stated timeframe.